**Tool prompt overhead on Claude Opus 5.6 vs. Claude Opus 5.5, with `tool_choice` on `auto`?**

It's 285 tokens on Claude Opus 5.6 and 286 on Claude Opus 5.5. The Sonnet pair follows the same pattern: Claude Sonnet 5.6 adds 285 tokens and Claude Sonnet 5.5 adds 286.

These figures are the size of the system prompt that the Claude API automatically includes to enable tool use. They hold when the request supplies at least one tool and `tool_choice` is `auto` or `none`. They exclude the tokens in your `tools` parameter and in `tool_use` and `tool_result` blocks, which are billed in addition. Anthropic's pricing table lists no `any` or `tool` count for these four models.